The credential behind the unaliased `provider "anthropic"` block decides where that block's Managed Agents resources land: Anthropic's Terraform provider puts them in the Claude API workspace the credential acts in. That workspace has to exist already when you plan. A workspace that Terraform itself is going to create doesn't meet this condition, so it needs a separate configuration that creates it first.